**`invalid_request_error` on Security posture results. A GET with no body, so what's invalid?**

A 400 `invalid_request_error` from this Compliance API endpoint has three causes: the `anthropic-version` header is missing or invalid, the URL carries a query parameter (the endpoint accepts none), or the Compliance API is not enabled for the parent organization. The error body has the same shape as in the rest of the Compliance API, and `error.message` names what to fix. A well-formed request looks like this:

```bash
curl --fail-with-body -sS \
  "https://api.anthropic.com/v1/compliance/organizations/91012d09-e48b-438e-a489-1bebfd8fa6f9/security_posture" \
  -H "x-api-key: $ANTHROPIC_COMPLIANCE_ACCESS_KEY" \
  -H "anthropic-version: 2026-10-21"
```

The third cause is not a flaw in the request, so editing headers or the URL won't clear it.